To learn which identity provider connection a failed SSO (single sign-on) attempt arrived through, check its `sso_login_failed` entry in the Claude Compliance API feed at `GET /v1/compliance/activities` and read `idp_connection_id`. Two situations leave you without a value. If the attempt matched none of the parent organization's identity provider connections, the field is `null` or missing, and if the entry predates the field, it is missing.